Summarized thinking is something the native Claude API can return and the OpenAI SDK compatibility layer cannot. The compatibility layer is the feature through which an official OpenAI SDK sends Chat Completions requests to Claude, and its responses don't include Claude's thinking. An application that needs to display or log a thinking summary should call the native Claude API instead.